An account manager at your company drafts an email telling a customer that ZDR (zero data retention) now applies to their Claude requests on Amazon Bedrock. The AWS account is opted in, but your Anthropic account team hasn't confirmed anything, and this eligible customer's requests still run in the old account. The email has to wait. Get the confirmation that ZDR is on, move the eligible traffic into the ZDR account, and send the message after that. Both actions belong to the setup step called "Confirm access and send traffic".